The push-based webhook approach holds the advantage in web scalability for a Claude ticket router. In this approach, the support ticket system sends webhook events to your routing service, which classifies each ticket's intent and routes it. Scheduled pulling, where your code retrieves the latest tickets at set times, is easier to implement but is the less web-scalable option. The price of choosing push-based is that your team needs to expose a public endpoint.